Right after setup, the developer of a wine-list formatter for restaurants spots a label on the profile that appeared for his app, and takes its arrival to mean he is cleared for launch. The app had nothing approved beforehand.

He is a step short. In the Claude Console on Claude Platform, he selected Enterprise Frontier Safeguards (EFS) and answered **No** to the question about his end users. For an application without an approved user profile, that answer makes the Console create or select one, and the profile is marked as non-promptable. The label he saw is that expected mark.

Approval is a separate matter: he still waits for Anthropic to approve the profile. In the meantime he can copy its ID from the Console's **User profiles** page. This single-profile path also assumes that he holds the key and bucket.